**Q: One of our business clients has lots of staff using our Claude-powered app, all under the company's single user profile. Should I make extra profiles so individual people can be told apart?**

Keep the one profile. User profiles, the opaque IDs a platform sends with Claude requests for each end customer, are created one per customer, and here the customer is the company. For a finer distinction, send an opaque identifier for each person in `metadata.user_id` as well. The user profile ID then says which company a request belongs to, while the `metadata.user_id` value separates the people within it. Sending `metadata.user_id` is optional and comes in addition to the profile ID, which still goes on every request.